A product manager for a home-appliance help app has feedback from testers: they like asking questions about PDF user guides, but they hesitate to act on answers with no visible basis. She needs a case for spending engineering time on a fix.

The app runs on Claude with Amazon Bedrock, so the fit is Claude's citations feature, which shows where information comes from in a document. It is enabled with `"citations": {"enabled": True}` in the PDF's `document` dictionary, and it gives PDF-based applications four benefits.

The first is verification, because users can check Claude's work by going back to the guide. The second is confidence, since knowing where information comes from builds trust in the responses. Transparency follows, as the AI's reasoning process becomes visible and auditable. The last is accuracy, because citations encourage more careful information extraction.